A code-review bot is midway through a session when `model_request_failed_error` shows up on the event stream. The developer assumes a passing glitch, since failed model requests of other kinds carry the same type.

With async tools in Claude Managed Agents (beta, header `managed-agents-2026-04-01`), there is a specific cause worth checking: the Messages API may be refusing async tools for the thread's model or for the organization.

If that is the cause, recovery takes two steps in order:

1. Interrupt the agent, which ends its open scripts.
2. Create a new session without async tools, by omitting `async_tools` or setting it to `{"type": "disabled"}`. When the model is the reason for the refusal, the new session can use a supported model instead.

The review work then continues in the replacement session.